**Merge organizations** puts a Claude Enterprise organization and a Claude Console organization under one shared parent. The Enterprise primary owner finds it in claude.ai under **Organization settings**, on the Organization and access page (`claude.ai/admin-settings/organization`). Two things must be in place for it to show: a parent organization, and a domain verified through the **Verify your domain(s)** step of single sign-on (SSO) setup. Hybrid deployments do not see it, and neither do organizations whose parent is enrolled in Centralized Management.